A help-center team needs 180 articles checked against a redesigned product interface. The developer wants the agent to list every article as a job up front, without starting 180 helper conversations at the same moment.

Anthropic's orchestration mode example for the Claude API, a session-level switch that fans work out to subagents, separates those two limits in Python:

```python
MAX_CONCURRENT = 10
MAX_TOTAL_SUBTASKS = 2 if DOC_TEST_MODE else 200
```

`MAX_TOTAL_SUBTASKS` caps how many subtasks the model may queue in a single Workflow tool call: 200, as long as the test-only `DOC_TEST_MODE` variable is unset. `MAX_CONCURRENT` caps how many subagents run simultaneously. All 180 articles fit in one call, with at most 10 subagents running at a time.

A team working from the PHP port should know it runs sequentially and ignores `MAX_CONCURRENT`. Either way, each subagent conversation adds token usage.